Flat accounting charges every input token at the fresh-input price, while cache-adjusted accounting applies the lower price of cached input. For a Claude app with a high cache rate, the two totals for one eval run separate fast. Swapping price sheets or using promo in place of standard rates shifts the figure as well, and the spread can reach severalfold. Stating and locking all of this before the search begins is known as pricing basis discipline.